**`destructiveHint` and `idempotentHint`**

`destructiveHint` and `idempotentHint` are optional fields of `ToolAnnotations` in the Python Agent SDK. `destructiveHint` defaults to `True`, meaning the tool may perform destructive updates. `idempotentHint` defaults to `False`; setting it to `True` means repeated calls with the same arguments have no additional effect. Each field is only meaningful when `readOnlyHint` is `False`, that is, when the tool isn't marked as leaving its environment unmodified. Clients shouldn't rely on either for security decisions.

```python
from claude_agent_sdk import ToolAnnotations

ToolAnnotations(readOnlyHint=False, destructiveHint=True, idempotentHint=True)
```